**New to Claude Code. Can I launch it in a more careful mode just this once, without editing any config files?**

Yes. A permission mode sets which actions Claude can take without asking you first, and the `--permission-mode` flag picks it for the one session you're about to start.

For Manual mode, whose config value is `default` and which asks before most file edits, shell commands, and network access:

```bash
claude --permission-mode default
```

For plan mode, which suits exploring a codebase before changing it:

```bash
claude --permission-mode plan
```

The flag outranks `permissions.defaultMode` in a settings file when a new terminal session starts. It isn't limited to interactive use, either: `--permission-mode` also works together with `-p` for non-interactive runs.